**When a customer is ready to buy, does the MyChatBot agent have to pass them to a person?**

Not when order taking is turned on. In that case the MyChatBot sales agent collects what it needs from the customer, namely name, phone and delivery address, and records the order in the conversation instead of handing the customer to a human. Order taking is something you switch on, and the MyChatBot connector for Claude has a tool for each direction:

```
enable_order_taking
disable_order_taking
```

MyChatBot's listing in the Claude marketplace introduces this feature with the line "Sell, don't just answer."